**What parts of an event does the log commit to?**

Every entry, or leaf, in the beta Access Transparency transparency log of the Claude Compliance API covers 11 required fields. They include the event's `id` and `type`, two timestamps (`created_at`, `accessed_at`), and three scope identifiers (`organization_id`, `organization_uuid`, `workspace_id`). The remaining four are `accessor_department`, `reason_code`, `actor`, and `resource_details`. Each fixed list of required and optional fields is called a leaf version. The version that stops at these 11 is `0x01`. The one that can also record, in the optional `user_profile_id`, the user profile under which the accessed or preserved data was created is `0x02`.